**Rollout checklist: before enabling on-demand compaction in a new environment**

With on-demand compaction, your application picks the moment to summarize. It sends a single request that includes the `compaction` parameter, Claude answers with a summary instead of a reply, and the conversation resumes from that summary. The feature is in beta, so confirm these items for each environment.

**1. The model is on the supported list.**
- Fable: `claude-fable-5-2`, `claude-fable-5-1`, `claude-fable-5`
- Mythos: `claude-mythos-5-2`, `claude-mythos-5-1`, `claude-mythos-5`, `claude-mythos-preview`
- Opus: `claude-opus-5-6`, `claude-opus-5-5`, `claude-opus-5`, `claude-opus-4-8`, `claude-opus-4-7`, `claude-opus-4-6`
- Sonnet: `claude-sonnet-5-6`, `claude-sonnet-5-5`, `claude-sonnet-5`, `claude-sonnet-4-6`
- Haiku: `claude-haiku-5-5`

**2. The platform offers it.** Beta availability covers the Claude API, Amazon Bedrock, Claude Platform on AWS, Microsoft Foundry, and Claude Models on Google Cloud in both its Anthropic managed and Google managed forms.

**3. The beta travels the right way.** The beta header value is `compact-2026-09-04`. Amazon Bedrock's `bedrock-runtime` works differently: the feature is reached there through the InvokeModel API, and the beta goes inside the request body.

**4. The beta is set on follow-up requests as well.** The summary arrives as a signed `compaction` block that later requests send back. Each request that carries the block needs the beta, just as the summarizing request did. Review the code path for ordinary chat turns along with the one that compacts, because a compacted conversation passes through both.